A robotics company's internal portal is getting a "my team" tab that lists the Claude Code sessions eight engineers ran on their laptops. The developer keeps hunting for a query parameter that accepts an employee ID.

No such parameter exists on the Compliance API's local session list, `GET /v1/compliance/apps/sessions/local`, available to Claude Enterprise organizations. The remote session list, which covers cloud sessions, has user and organization filters, but the local list has neither. It returns metadata, without transcript content, for every linked organization the Compliance Access Key can read.

Time is the available way to narrow the request. The filters are `created_at.gte`, `created_at.gt`, `created_at.lt`, `created_at.lte` and `updated_at.gte`. The portal can request a window such as `created_at.gte=2026-07-01T00:00:00Z`, then keep only the entries whose `user.id` or `organization_uuid` field matches the team in its own code.